Within 10 working days of first receiving notice of an unanticipated adverse device effect, a device trial's sponsor must deliver the results of its evaluation to three audiences: the FDA, every reviewing Institutional Review Board (IRB), and the participating investigators. The obligation continues past that report, since any further reports on the effect that the FDA requests must also be submitted. These terms come from the example text for device protocols in FDA-Clinical-Protocol-Template.md, the template used by the clinical-trial-protocol skill in Anthropic's anthropics/healthcare repository.